# Troubleshooting Claude apps gateway on Cloud Run and GKE

Claude apps gateway signs in Claude Code users and forwards model requests to an upstream, here Google Cloud's Agent Platform. The checks below apply to deployments adapted from Anthropic's Google Cloud example.

**Cloud Run rejects the image.** Look at how it was built. Cloud Run needs linux/amd64 and refuses a buildx OCI image index. Rebuild from the `linux-x64` glibc binary with both flags, then push the result to Artifact Registry:

```bash
docker build --platform=linux/amd64 --provenance=false \
  -t "${REGION}-docker.pkg.dev/${PROJECT_ID}/claude-gateway/gateway:<version>" .
```

**`/login` rejects the gateway's address on GKE.** Check the Ingress class. Class `gce` is external and provisions a public forwarding-rule address, which fails the private-network check on `/login`. Replace it with an internal Ingress of class `gce-internal`. The Cloud Run equivalent is an internal Application Load Balancer, which you create yourself.

**The gateway cannot reach its database.** The example's Cloud SQL for PostgreSQL instance is created with `--no-assign-ip` on a VPC through Private Services Access, so it has no public IP. The Cloud Run or GKE runtime has to be on that VPC or routed into it. Compare your connection string with this form:

```
postgres://gateway:<password>@<private-ip>:5432/claude_gateway?sslmode=require
```

**Requests fail for one model.** Inspect `region` in the `upstreams` entry of `gateway.yaml`. It should be `global` or a region offering every model your developers use.

**Calls to Agent Platform are not authorized.** An entry with `auth: {}` makes the gateway use Application Default Credentials from the runtime service account, so verify which account the container runs as.